Do experienced users show more fluency than newcomers? What about behaviors that never appear in a Claude.ai chat? Does prompting people to iterate actually make them evaluate more critically? These questions were still open in February 2026, and Anthropic said it planned to pursue them through cohort analyses of new versus experienced users, qualitative methods, and study of causation. It announced those three plans as follow-ups to the AI Fluency Index.